Some workflows should start only when a person asks for them, such as planning a vacation or summarizing meetings from a ready-made template. In the Model Context Protocol (MCP), the server feature that waits for that explicit request from the user is called a prompt. A developer building an AI application on MCP can present these templates in whatever way suits the application, because the protocol leaves the design of the interface to implementers.